**I assumed strict tools meant I never had to check the output. Still true when going from Claude Opus 5.5 to Claude Opus 5.6?**

Don't rely on that. If you use structured outputs or strict tools with Claude Opus 5.6, handle output that fails your schema. Also strip nonstandard keywords, `nullable` for example, from output schemas and strict tools. Both steps apply from Claude Opus 5.5, 5, 4.8, 4.7, 4.6, 4.5, 4.1, Claude Sonnet 5.5, and Claude Sonnet 5.

Code coming from Claude Opus 4.5 or 4.1 has a parameter change too: `output_format` gives way to `output_config.format`. The SDK spellings are `output_config.format_` in Ruby, `outputConfig.format` in Java and PHP, and `OutputConfig.Format` in C# and Go.